An operations manager at a subscription business notices that many unresolved tickets need something done, such as money returned or an account updated, and not just something explained. He asks how much further automation could go if the software carried out those steps itself.

Pedro Tabacof, Staff Machine Learning Scientist at Intercom, made a forecast on this in Anthropic's case study on Intercom. He was speaking of Fin, Intercom's Claude-powered AI agent, and its ability to take actions for customers such as processing refunds and managing account changes. "This capability to handle complex workflows autonomously will take us from 50% average resolution rates to potentially 80 or 90%," he said.

The manager should read the 80 or 90% as Tabacof's prediction of a potential average, not as a measured result.